**Q: Does Claude do all its reasoning up front and then fire off tools blindly? I'd like it to reconsider after each result and tell users what's happening.**

Claude Platform has thinking features for both wishes. Interleaved thinking has Claude think between tool calls, about each result, before it acts.

For keeping users informed, two features differ in timing and form. Progress updates are short notes Claude writes between tool calls; they come back as text while the reasoning stays hidden. Thinking titles are short status lines that say what Claude is working on, and they are streamed while it thinks. A note after a database lookup would be a progress update, while a status line during reasoning would be a thinking title.